**Worked example: a regulated bank and Claude via AWS AI Factories**

Anthropic explains Claude via AWS AI Factories with a hypothetical bank. The case can be followed step by step.

**The constraint.** The bank operates in a country whose regulations require account records to remain in the bank's own data centers. Regulation and sovereignty rules put some organizations in this position for their most sensitive data, and Anthropic said at AWS re:Invent that Claude had not been available in such data centers until then.

**The work.** The bank wants Claude for fraud prevention or anti-money laundering investigations, which need to correlate sensitive financial activity across millions of transactions.

**The deployment.** Claude via AWS AI Factories brings Claude models to the bank's own data center. AWS deploys the infrastructure and operates it. According to Anthropic, AWS and Anthropic were bringing Claude models on premises for the first time with this offering.

**The data path.** Inference, the running of the model on a prompt, takes place entirely in the customer's data center. Prompts and outputs therefore stay on premises by default.

**The models.** Under the announcement, customers will have Claude Opus, Claude Sonnet and Claude Haiku models. Whether the bank could use Claude Fable depends on location, since access to Claude Fable will vary by geography.

**Misuse prevention.** Many customers in regulated industries like financial services and healthcare need to prevent misuse of AI without giving up control over where data is stored or who can access it. Enterprise Frontier Safeguards (EFS) addresses that need. It was developed with more than 100 customers and with cloud partners including AWS, and Anthropic says it provides state-of-the-art detection of sophisticated misuse while remaining compatible with zero data retention (ZDR). Anthropic said EFS will also be available in AWS AI Factories.